To find case law, legislation or legal commentary from a Claude conversation, and then read a decision or statute in full, a user can search Clio Library. Claude gets that ability from the Clio plugin, listed in the Claude marketplace. Clio Work is a prerequisite, and the user's plan determines which jurisdictions and features are included.